**Q: I moved to `computer_toolset_20260801` on the Claude API, and my handler that checks for a tool called "computer" never fires. What do the calls look like now?**

Each call is a `tool_use` block whose `name` is the specific member tool, meaning the individual action: `screenshot`, `left_click`, `type`, `zoom` and so on. The word "computer" now appears in a separate field, `toolset_name`. The identifying fields of a screenshot call are:

```json
{"type": "tool_use", "name": "screenshot", "toolset_name": "computer"}
```

Use `"toolset_name": "computer"` to recognize a computer toolset call, then dispatch on `name` to choose the action. The toolset's calls often come several to a turn, so loop over all the `tool_use` blocks in the response instead of handling only the first one.